Hobbyists who build family trees will soon get a helper that rearranges charts in their genealogy software for them. The product manager wants it switched on by default for every account in the next update, announced afterward in a newsletter.

The helper relies on Claude Platform's computer use tool (`computer_toolset_20260801`), which gives Claude screenshots and mouse and keyboard control of a desktop. The order of the rollout has to change: a product should inform end users of the relevant risks and obtain their consent before enabling computer use.

The developer can leave the helper off until a user has seen a notice and agreed. The notice can explain that computer use has unique risks, that they are heightened when it interacts with the internet, and that instructions hidden in webpages or images (prompt injection) are one of them. The app includes the toolset in requests only for users who have consented.